**Q: A developer at our customer tried to link their Claude Console org to our app and bounced back with access denied. Also, will every user over there need to approve separately?**

Only a user with the Admin or Billing role in the customer's Claude Console organization can approve a link under linked billing, which is in beta. Anyone else who tries is sent back to your app with an access denied error. Plan a handoff for this case, such as a way to pass the request to an administrator.

Separate approvals aren't needed, because one approval covers the whole organization. The link belongs to the organization, so it stays active if the person who approved it leaves. Each organization can have one link per app.